**Windows admin here. Which registry keys does Claude Desktop read for policy, and how does that relate to GPO or Intune?**

Claude Desktop on Windows has three configuration locations. Machine policy at `HKLM\SOFTWARE\Policies\Claude` takes the highest precedence, user policy at `HKCU\SOFTWARE\Policies\Claude` follows, and local user configuration in `%LOCALAPPDATA%\Claude-3p\configLibrary\` ranks lowest. A Group Policy Object or an Intune configuration profile writes to the two registry policy paths. Don't read that ranking as layering between the hives, though: when machine policy is present, the app ignores the `HKCU` key entirely. Put all of a device's managed keys in one location, preferably `HKLM`.